# How to add a foreign asset and record a filing with `/ip-legal:portfolio`

These steps use the portfolio skill of the `ip-legal` (IP Counsel) plugin in Anthropic's claude-for-legal repository. The skill works from a register file at `~/.claude/plugins/config/claude-for-legal/ip-legal/portfolio.yaml`, and its command takes one of four arguments: `--report [--days N]`, `--add`, `--update` or `--audit`.

**1. Start the add flow.**

```
/ip-legal:portfolio --add
```

The skill goes through the new asset interactively, covering its type, jurisdiction, number, dates, owner and business owner.

**2. Check whether the jurisdiction is built in.** The skill carries maintenance rules for a limited list of jurisdictions and asset types. For EPO and national patents, it says annuities are typically due each year, counted from filing or from national phase entry. It also says national rules vary, so the schedule has to be confirmed for each jurisdiction.

**3. Capture a custom rule if it is not.** When the jurisdiction falls outside the built-in list, the add flow captures a custom rule. The maintenance mechanic goes into the register's `custom_rules` block, and reports then show the asset as `agent_managed`. For such an asset, the status comes from confirming with the foreign associate, and the skill does not compute a date under rules it doesn't understand.

**4. Record later events.**

```
/ip-legal:portfolio --update
```

This mode records that a maintenance filing or fee payment was made, syncs with the IP management system, or changes an asset's status. Before any deadline is set to `filed`, the skill tells Claude to enforce the consequential-action gate, the plugin's practice of holding consequential actions behind explicit confirmation.